Anthropic's PHP SDK and its C# SDK each launched in beta in 2025, as client SDKs of the Claude Platform. The PHP SDK launched on August 27, 2025, and its GitHub repository is `anthropics/anthropic-sdk-php`. The C# SDK launched on September 8, 2025, and its GitHub repository is `anthropics/anthropic-sdk-csharp`.